Three siblings in Canada are at different stages with housing. Marc, a line cook, has never owned a home and is preparing to buy one. Élise's current mortgage term is ending, and she has to renew. Paul already owns a house and wants to replace his loan with a new one. They wonder whether one tool could serve all of them.

The Ratehub Mortgage plugin for Claude names exactly these groups. Its Claude marketplace listing addresses first-time home buyers, people renewing their mortgage and people refinancing, and says the tool compares real-time mortgage rates to help save them time and money.

The plugin's tool names reflect these situations: `get_purchase_rates` matches Marc's purchase, `get_renewal_rates` matches Élise's renewal, and `get_refinance_rates` matches Paul's refinancing. Each sibling can add the plugin with the listing's "Add to Claude" link.